Yuki's scheduled Claude Code job depends on an MCP server that is slow to start. She considered adding a delay to her script, fearing that Claude would begin before the server's tools were ready.

```bash
claude -p --mcp-config ./mcp.json "query"
```

From Claude Code v2.1.221 onward, this combination handles the timing. When `--mcp-config`, the flag that loads MCP servers from JSON, is passed together with `-p`, Claude Code holds the first turn until servers that are still pending have connected. The wait lasts at most the `MCP_TIMEOUT` startup timeout, which defaults to 30 seconds.

There are two exceptions. A server whose tool list is cached skips the wait. And if Yuki's job runs in a self-hosted environment, a shorter wait is used instead.